A 403 status from a request for an MCP tunnel certificate on the Claude Admin API is worth inspecting further: the response body's `error.details.error_code` field may hold a specific code. For Get Tunnel Certificate, the code listed with that status is `sandbox_egress_restricted`. Error handling should still cover the general HTTP errors, since any method can return those too. This endpoint is deprecated and will be removed once its migration window has passed.